SWE-bench Pro gets a specific check in Anthropic's Claude Platform guide "Optimizing for cost and intelligence": a look for recall, meaning a model reproducing parts of tasks it saw in training. The benchmark is public, which is why the concern arises. Scale AI published it in 2025 as "SWE-Bench Pro: Can AI Agents Solve Long-Horizon Software Engineering Tasks?"